"Prompt is too long" became easier to recover from in Claude Desktop v6.28899.2 (2026-11-19) for third-party (3P) deployments. The improvement applied in Cowork, Chat and Code when the tool results of one reply overfilled the context window. Claude compacted without the largest results and went on, or the next message worked. Scheduled tasks, very large PDFs and some gateways could still end the session.